A contributor added a feature to the Anthropic TypeScript SDK that needs one of Node's built-in modules. She loaded it lazily, expecting browsers never to reach it, yet the browser build failed.

CLAUDE.md in the anthropic-sdk-typescript repository explains why. The SDK runs on Node, Deno, Bun, edge runtimes, and in browsers. Bundlers follow every statically resolvable import, including a lazy `import('./relative/path')`, and a `node:` builtin in the resulting chunk fails a browser build.

The rule that follows is about placement. Code that references a Node builtin lives in a module named `node.ts`, which the package.json `browser` field swaps for a shim, a stand-in module. Everything else in `src/` is runtime-agnostic, and eslint enforces this. One form is exempt: `import type` of a builtin is fine anywhere, because types are erased.